**Does the Automations.app Brevo plugin have anything for API access or webhooks?**

It does. The skill is named brevo-api-and-webhook-planning, and it is one of the 12 in Brevo Skills – Automations.app on the Claude marketplace. The listing gives it two jobs: planning Brevo reporting access, or reviewing how webhook data is handled. Three constraints shape that work. The skill uses approved account scopes, it keeps to minimal fields, and it relies on synthetic fixtures, which are made-up test data rather than real records. Note that the listing describes its role as planning and review.